# Anatomy of a Claude plugin

A Claude plugin is a folder. It bundles skills, MCP connectors, commands, and agents in whatever combination the author needs, so that a person adds all of them together. Some plugins wrap a product that already runs a remote MCP server, and others hold nothing more than a single skill.

Each part of the folder has a set location. Take a plugin named `expense-reports`, built for a fictional finance product:

| Path inside `expense-reports/` | Role |
| --- | --- |
| `.claude-plugin/plugin.json` | The manifest, which describes the plugin |
| `skills/file-expense/SKILL.md` | A skill, which tells Claude when and how to do a task |
| `.mcp.json` | An optional reference to a remote MCP server |

The `.claude-plugin/` directory is reserved for the manifest alone. All other files and folders, including `skills/` and `.mcp.json`, sit at the top level of the plugin.

A skill file follows the pattern `skills/<skill-name>/SKILL.md`. It opens with `name` and `description` frontmatter between two `---` lines, and the instructions come after it. Those instructions may call tools from the plugin's MCP connector. When the plugin has no connector, the skill should contain no such tool calls.

The connector file names a server and points to it by URL:

```json
{
  "mcpServers": {
    "expenses": {
      "type": "http",
      "url": "https://mcp.example.com/mcp"
    }
  }
}
```

A plugin with only a skill omits `.mcp.json`. The address above is a placeholder with no server behind it, so this connector fails to connect until a real URL replaces it.

Developers test and validate the finished folder with Claude Code. That step comes before pushing the plugin to GitHub and submitting it to Anthropic's directory.